**Glossary: Claude API limits beyond the per-model table**

The Messages API measures requests per minute (RPM), input tokens per minute (ITPM), and output tokens per minute (OTPM) for each model class. The terms below name other limits that an organization can meet.

**Ramp limit.** A cap on the growth rate of an organization's token usage on a model. When usage jumps sharply, requests can fail with a 429 error although ITPM and OTPM still have room. A cluster of requests sent within a few seconds can be treated as such a jump.

**Batch request.** In the Message Batches API, one part of a Message Batch. A batch can hold thousands of them, and every one counts toward the limit on the processing queue.

**Processing queue.** The set of batch requests still waiting for completion. A batch request leaves it only when the model has successfully processed that request.

**Create endpoints (Claude Managed Agents).** Endpoints that create things such as agents, sessions, and environments. An organization may send 300 requests per minute to them.

**Read endpoints (Claude Managed Agents).** Operations such as retrieve, list, and stream, limited to 1,200 requests per minute per organization. Both Managed Agents limits are independent of the Messages API rate limits.

**Files API limit.** One per-organization limit that upload, list, retrieve, download, and delete operations all draw on. It is separate from the Messages API limits.

**Fast mode rate limits.** Limits for requests sent with `speed: "fast"`, kept apart from standard rate limits and applied to every model that has fast mode. Going over one produces a 429 error carrying a `retry-after` header.